Opening "Recent files" or listing a folder without any scope is ruled out as a way of finding documents in Anthropic's Small Business plugin. A query to a connected store like Google Drive or Dropbox has to include the business name, a program or project name, or the exact file name supplied by the owner. The plugin's `tenant-scope.md` file sets this out as rule 2 of four and titles it "Search by name, never browse."